# Reference card: ZDR and HIPAA side by side for workflow runs

This card compares the two data handling statuses of dynamic workflows, a beta feature of Claude Managed Agents. With it, an agent writes a workflow, which is a program that runs many agents and combines their results. A workflow run is one execution of such a program.

| | Zero data retention (ZDR) | HIPAA |
| --- | --- | --- |
| Status | Not eligible | Not eligible |
| Listed exception | Self-hosted Managed Agents under Legacy ZDR | None |
| Accompanying detail | Sessions are stateful resources; transcripts persist until you delete them | Applies to all Managed Agents sub-features |

**The exception row.** The two columns share a status and differ here. ZDR has exactly one listed exception, and it covers Managed Agents that are self-hosted and under Legacy ZDR. In every other case, Managed Agents and its workflow runs are not eligible for ZDR. That exception does not carry over to the HIPAA column.

**The detail row.** A session keeps state, so its transcript stays until you delete it. That is true of sessions that use dynamic workflows as well. On the HIPAA side, the ineligibility reaches every sub-feature of Managed Agents, and dynamic workflows are one of those sub-features.

**Endpoints.** The statuses above are listed for three endpoints:

- `/v1/agents`
- `/v1/sessions`
- `/v1/environments`

None of the three is eligible for HIPAA. None is eligible for ZDR either, unless the self-hosted Legacy ZDR exception applies.